**Q: I want a bash hook for Claude Code that fills in one particular MCP form, the one asking only for `project_key`, and doesn't touch anything else. How do I detect that form?**

Compare the form's field names. An `Elicitation` hook receives the MCP server's input request as JSON on stdin, and `requested_schema.properties` lists the fields. This script uses `jq` to extract the keys and accepts only when `project_key` is the single field:

```bash
#!/bin/bash
input=$(cat)
fields=$(jq -c '.requested_schema.properties // {} | keys' <<<"$input")

if [ "$fields" = '["project_key"]' ]; then
  jq -n '{hookSpecificOutput: {hookEventName: "Elicitation", action: "accept", content: {project_key: "DOCS"}}}'
fi
```

A matching request is answered with `DOCS` and no dialog appears. For any other request the script prints nothing, so Claude Code shows the dialog as usual.